**Q: Ugh, I ran `/clear` in Claude Code and the URL of the page Claude published is gone from my terminal. Any way to get it back?**

Run `/artifacts`. Claude Code reads that list from your claude.ai account, so it still works after `/clear`, in a brand-new session, or when the link has scrolled out of the terminal. Select your artifact (the name for a live page Claude Code publishes to claude.ai), then press `c` to copy its link or `o` to open it.

If you'd rather look in a browser, go to claude.ai/code/artifacts. That gallery lists the artifacts you've created.